**One call pattern for bar, pie and line charts on company profile slides**

Adding a bar, pie or line chart to a banking company profile slide in PptxGenJS takes the same three arguments each time: the chart type, a data array whose entry carries `name`, `labels` and `values`, and the options.

```javascript
slide.addChart(pptx.charts.LINE, [{
  name: 'Revenue ($B)',
  labels: ['FY21', 'FY22', 'FY23', 'FY24', 'FY25E'],
  values: [44.5, 46.7, 48.5, 51.4, 54.2]
}], { x: 0.3, y: 1.2, w: 9.4, h: 5.5 });
```

Swapping the first argument among `pptx.charts.BAR`, `pptx.charts.PIE` and `pptx.charts.LINE` selects the chart. Worked examples of each, using sample figures, appear in fsi-strip-profile, a skill in the investment-banking plugin of Anthropic's anthropics/financial-services repository on GitHub.